Requests through a Claude Enterprise MCP tunnel break instantly on any install whose certificate authority (CA) has been revoked, and they keep failing until the CA is replaced or an Owner adds it back. To avoid that outage while swapping CAs, get every install serving the new certificate, then pass a test with a tool call. After that, give an Owner the old CA's recorded fingerprint so that they can revoke the matching entry in the tunnel's **Certificates** list.